# How to allow a host for a Claude Tag Bundle with curl

A Bundle Domain is a network rule of a Claude Tag Bundle: it allows or blocks requests in the sessions that can use that Bundle. The beta Claude Tag organization endpoints of the Claude API create one with a single POST request.

1. Put the Bundle's identifier in `BUNDLE_ID`. It starts with `capp_` and goes into the path `/v1/organizations/claude_tag/bundles/$BUNDLE_ID/domains` on `https://api.anthropic.com`.
2. Put your API key in `ANTHROPIC_API_KEY`.
3. Write the body. Two fields are enough: `action`, an object that says what happens to the requests, and `match`, an object whose `hosts` array says which requests are covered.
4. Send the request with four headers: the content type, the API version, the beta value and the authorization.

```bash
curl https://api.anthropic.com/v1/organizations/claude_tag/bundles/$BUNDLE_ID/domains \
    -H 'Content-Type: application/json' \
    -H 'anthropic-version: 2026-10-21' \
    -H 'anthropic-beta: experimental-claude-tag-2026-10-21' \
    -H "Authorization: Bearer $ANTHROPIC_API_KEY" \
    -d '{
          "action": {
            "type": "allow"
          },
          "match": {
            "hosts": [
              "example.com"
            ]
          }
        }'
```

Because the body leaves out `methods` and `ports`, the rule lets through `GET`, `HEAD`, and `OPTIONS` on port 443 and nothing more. Allowing a named host also stops other methods that only the environment allowed.

In an Anthropic-hosted environment, the rule does not apply to Claude's fetch tool or to API requests and Git operations on GitHub. After a timeout or a 5xx you can send the same request again; a 409 tells you that the Bundle Domain was stored.